**Q: New to Claude Cowork. Is there a special mode I need to switch on before giving it a task?**

That depends on what your message box shows. If it has no separate Chat and Cowork options, there's nothing to switch: describe your task in any conversation. It begins as a chat, and it moves to the cloud when the task needs to run code or work with files.

If your message box shows **Chat** and **Cowork** as separate options, you have the legacy interface, and you need to select **Cowork** before you describe the task. The Claude in Chrome side panel is the exception, because it skips that selection step.